**Error-message template: file not found**

The error-message template in the documentation-patterns reference of the command-development skill, part of Anthropic's plugin-dev plugin, handles a file argument that does not exist. It tests `[ ! -f "$1" ]` inside the Claude Code slash command, reports the path, and adds lists headed COMMON CAUSES and SUGGESTIONS before exiting.

```markdown
if [ ! -f "$1" ]; then
  ❌ ERROR: File not found: $1

  The specified file does not exist or is not accessible.

  COMMON CAUSES:
  1. Typo in file path
  2. File was deleted or moved
  3. Insufficient permissions

  SUGGESTIONS:
  - Check spelling: $1
  - Verify file exists: ls -la $(dirname "$1")
  - Check permissions: ls -l "$1"

  Exit.
fi
```